`name`, `description` and `metadata` are the descriptive body parameters of Create Environment (`POST /v1/environments`), a beta endpoint of the Claude API. The required `name` is a human-readable string with a minimum length of 1 and a maximum length of 256. The optional `description` is a string capped at 1024 characters. The optional `metadata` is a map of key-value pairs supplied by the user, with strings as values.

```json
{
  "name": "python-data-analysis",
  "description": "Python environment with data-analysis packages.",
  "metadata": {"team": "analytics"}
}
```